**Avoiding an unreviewed chart during an MCP Tunnels upgrade**

A team may vet the rendered manifests of one chart version and then deploy another without noticing. With MCP Tunnels, the private beta feature connecting Claude to private MCP servers, this can occur whenever `helm upgrade` runs with no version specified, because Helm then pulls whatever is newest in the registry. The safeguard is to always include `--version`, for instance `--version 0.1.0`, so the upgrade uses the release that was actually examined.